# Decision Guide: Which Tool Calls Does the Ruby Tool Runner Execute?

The tool runner in the Anthropic Ruby SDK runs the loop of calling tools and returning their results to Claude. Two beta features affect which calls it makes.

**If you define a tool mid-conversation, the runner won't call it.** The `inline-tools-2026-09-15` beta lets a `role: :system` message carry a `tool_addition` block that defines a tool by value, as in `{type: :tool_addition, tool: {type: :tool_definition, definition: Calculator.new}}`, where `Calculator` is an `Anthropic::BaseTool` subclass. The `definition` accepts the same forms as a `tools:` entry, and the tool's `tool_use` blocks get `parsed` in the same way. The runner still calls only the tools passed in `tools:`, so put a tool there if the runner should execute it.

**If a message thread's turn stopped early, pick how to resume it.** A message thread keeps the conversation on the server. With `resumption` enabled and the `resumption-2026-10-08` beta, a reply on a thread can stop before it is complete. You have two routes:

- *Let a runner continue.* When a runner from `thread.tool_runner` stopped there, call `thread.tool_runner` again and repeat any `add_tools` and `remove_tools` on the new runner. This runner also executes the turn's earlier tool calls. Those calls don't appear in the message it yields, and they include calls at which an earlier runner stopped with `break`.
- *Choose the calls yourself.* Finish the turn with `send_message`, passing no messages, and then answer the tool calls in your own code.

On the second route, the resuming call returns just the rest of the turn. The content that came before, including the tool calls awaiting answers, is in `thread.messages`, so read the calls from there.